`organization_role` is an optional argument of `anthropic_service_account` in the Anthropic Terraform provider; left unset, it defaults to `developer`. It caps what a federated Claude API token can do, together with the `oauth_scope` of the federation rule: the token gets only what both allow. The account itself is just an identity, drawing its abilities from workspace memberships and the rules that target it. A workflow whose rule has `workspace:developer` scope manages resources inside the workspace, but not organization resources like workspaces, service accounts, federation issuers or federation rules.